**An inline `experimental.monitors` array in Claude Code**

`experimental.monitors` can hold monitor entries directly in a Claude Code plugin's `plugin.json`. The manifest below declares one monitor, `deploy-status`, whose shell command runs the plugin's `scripts/poll-deploy.sh` as a persistent background process. Its `when` value makes Claude Code start it the first time the `deploy` skill runs.

```json
{
  "experimental": {
    "monitors": [
      {
        "name": "deploy-status",
        "command": "\"${CLAUDE_PLUGIN_ROOT}\"/scripts/poll-deploy.sh",
        "description": "Deployment status changes",
        "when": "on-skill-invoke:deploy"
      }
    ]
  }
}
```